A retired accountant has a call with her health coach tomorrow. Tonight she wants to reread what the coach wrote, check her latest blood work and remind herself which habits she agreed to work on.

The Levels connector lets her do this preparation in Claude. Levels is the service that holds her glucose, food and lab data, and the connector brings that data into the chat. There she can view her lab results and biological age, summaries of her health documents, her program and habits, app insights, and her coach message threads. One limit applies to the last item: coach message threads are read only. She can reread the conversation with her coach in Claude, but she cannot write to the thread from there.